EFS, short for Enterprise Frontier Safeguards, carries beta status at Anthropic. A customer gets it under the agreement that the customer has with Anthropic. Examples of such terms are the Internal use only terms, the Commercial Terms of Service (https://www.anthropic.com/legal/commercial-terms), and the Service Specific Terms (https://www.anthropic.com/legal/service-specific-terms). This holds as well for a company that uses Claude in a software vendor's product and applies for EFS from that vendor's link.